Someone who wants to learn what Claude Code can do has a teaching tool built into the product itself. Interactive lessons on Claude Code features, shown with animated demos, arrived on April 1, 2026 as part of version 2.1.90. The slash command that provides those lessons is `/powerup`.